**Transcript grading for agents**

Transcript grading asks whether a Claude agent "said the right things" during a run. For coding and tool-using agents it is the weakest eval signal. Its proper use is limited to process guardrails, for example that the agent asked before deleting something or did not leak a secret. Correctness is graded programmatically on the workspace's end state. A judge model is reserved for taste dimensions that code cannot see, such as readability, minimality or the PR description.